**Q: Our people keep asking me how much they're allowed to spend. We sign in through a Claude apps gateway. Does Claude Desktop show that anywhere?**

It can, under Settings > Usage. For third-party deployments, where Claude Desktop is deployed with a third-party provider, v18.35363.2 (2026-12-04) added the spend limit to that page. The limit appears for people who sign in to a Claude apps gateway that reports one, so it depends on your gateway reporting a limit.

According to the same release, Settings > Usage also has a "This month" range. A total is shown as well, but only where cost estimates are on. If someone sees the range and no total, check whether cost estimates are turned on.